A partner at a buyout firm is tired of AI examples drawn from branch banking, since little of that resembles her day. She wants examples grouped by the kind of finance a firm actually does. Anthropic's deployment guide for financial services, introduced in the May 5, 2026 article "Deploying Claude across financial services," organizes Claude use cases by sector. There are three groupings: investment banking and private equity, wealth and asset management, and retail and commercial banking. The partner's work falls under investment banking and private equity, while a portfolio manager would look to wealth and asset management, and a commercial lender to retail and commercial banking.